A contractor inherits an identity provider registration for Claude Desktop on 3P at a law firm. The redirect URI on file reads `http://localhost:9000/callback`, and she has no rights to edit it. She has to make the app's Workforce Identity sign-in for Vertex AI match what is registered.

The `inferenceVertexWorkforceOidc` object (since version 1.10628.0), which describes the organization's OpenID Connect provider, has a `redirectHost` attribute for this case. It is an enum with two values, `127.0.0.1` and `localhost`. `localhost` should be used only when the provider's registered redirect URI specifies it, as it does here.

```json
{
  "inferenceVertexWorkforceOidc": {
    "clientId": "<client ID>",
    "issuer": "https://idp.example.com",
    "redirectHost": "localhost",
    "redirectPort": 9000
  }
}
```

`redirectPort` fixes the loopback port, which a provider that requires an exact port match needs.